`PreModelSwitch` is a TypeScript Agent SDK hook event that fires before a requested model switch takes effect. Its input, `PreModelSwitchHookInput`, describes the switch with the strings `from_model` and `to_model`, a `requested_model` that is a string or `null`, and a `source` of `"command"`, `"picker"` or `"sdk"`. The remaining fields estimate the cost of the switch.

```typescript
type PreModelSwitchHookInput = BaseHookInput & {
  hook_event_name: "PreModelSwitch";
  from_model: string;
  to_model: string;
  requested_model: string | null;
  source: "command" | "picker" | "sdk";
  context_tokens: number;
  prompt_cache_warm: boolean;
  cache_ttl: "5m" | "1h";
  estimated_cache_write_usd: number;
  pricing: "configured" | "catalog" | "default";
};
```